Kenji, a backend developer at an online bookstore, gets a message from the company's bookkeeper: "Please put our tax number into that AI account. Where does it go?" He set up the Claude Console organization months ago and would like to have a direct link instead of clicking through menus.

The place he needs is the Organization page of Claude Console, and its address is platform.claude.com/settings/organization. An existing organization's tax or VAT ID is added or edited on that page. Kenji logs in to his API Console account, opens platform.claude.com/settings/organization, types in the tax or VAT ID that the bookkeeper supplied (or modifies the one already there), and finishes by clicking "Save changes".